Priya maintains an internal dashboard showing which outside services her company has connected to Claude. She is writing its error handling and wants to know which failures need a branch of their own.

Her data comes from List Connectors in the Claude API, `GET /v1/organizations/connectors`, which lists the remote MCP servers (Connectors) that an organization has added for its members. The endpoint has one error code of its own, `too_many_connectors`, returned with HTTP status 400. It can also return the API's general HTTP errors. Because a malformed `organization_id` also produces a 400, Priya checks `error.details.error_code` in the response body and not the status alone.

The Connectors API is in beta and requires the header `anthropic-beta: ce-connectors-2026-09-16`. It is available to Claude Enterprise organizations only, not to Claude Platform (Claude Console) organizations or those with HIPAA readiness enabled.